**Q: My whole report fits in the prompt, so I'm under the limit. More context can only help Claude, right?**

Fitting within the token limit doesn't remove every drawback. Claude becomes less effective with extremely long prompts, and its performance degrades when there is too much information to sift through. If someone asks about a company's risks and you supply an entire lengthy financial report, most of the prompt has nothing to do with the question. Retrieval Augmented Generation (RAG) avoids this by splitting the document into chunks and including only the relevant ones, which gives Claude focused context. Including everything does sometimes work fine, so weigh this drawback against the effort of building chunking and search.